Claude Fable 5.1's published system prompt is the one that the model uses in two named places: claude.ai and the Claude apps. Anthropic makes it available to read in the Claude Platform documentation, at https://platform.claude.com/docs/en/release-notes/system-prompts/claude-fable-5-1. The prompt belongs to Claude Fable 5.1 specifically, a legacy model released September 1, 2026 whose Claude API model ID is `claude-fable-5-1`.